Someone who left Claude Fable 5 working through many tool calls gets a first look at the results in the closing message. That message should therefore orient them afresh: a single sentence giving the outcome, then the detail behind it. A commit or flag named along the way is explained in an ordinary clause of its own, while invented labels, arrow chains and stacked hyphenated compounds are dropped, even if clarity costs length. Writing this way is termed re-grounding, and the suggested readability addendum for Claude Fable 5 prompts requests it.